Six months in, the operations head of an online furniture startup notices that the automated helpers her team set up now do real work every day, and nobody double-checks them out of nervousness anymore. She wonders what comes next.

Anthropic's article "Building AI agents for startups", published November 3, 2025, describes this stage as scaling from initial wins. Its condition is twofold: the AI agents are handling real work, and the team trusts them. Once both hold, Anthropic says, a startup can build something bigger, namely shared systems that work across multiple functions. Those systems are meant eventually to handle the complex, high-stakes processes that drive business outcomes. So her next step, by this account, is to move from isolated deployments toward systems that several parts of the company use.